Better auto-generation of circuit board reference designs was the aim once Anthropic and Diode Computers had a well-defined task and clear criteria for judging success and failure. With those in place, the two companies worked together to introduce improvements into model training. As Anthropic reported in "Making Claude a better electrical engineer," the models whose training received them were Claude Sonnet 4.5 and subsequent Claude models.